The Activity Feed of the Claude Compliance API outlasts the files it describes. Once a file is deleted, its content can no longer be retrieved through the API, and requests for the file return a 404 `not_found_error`. The activity records about that file are kept, and they stay in the feed for the 6-year retention window.